**I'm on the free version of Claude. I assumed slides and designs were paid-only. Is that true?**

That assumption is wrong. Every Claude plan, Free included, lets you ask for an artifact, which is work Claude builds in a panel beside your conversation and gives its own page and link. On Free you can make Claude Docs for documents, Claude Slides for decks, and Claude Design for designs. You could attach a report and ask, "Make a six-slide Claude Slides deck from this report for my leadership team." Some other kinds do need a paid plan, such as Claude Sheets (in beta), Claude Whiteboards (in beta), and Claude Data.